**How does tabular-review decide which matter it's working on and where results go?**

In Anthropic's `anthropics/claude-for-legal` repository, the `corporate-legal` plugin's `tabular-review` skill checks `## Matter workspaces` in the practice-level CLAUDE.md. When that feature is disabled, which is the default for in-house users, the skill uses practice-level context. If it is enabled and no matter is active, the skill asks the user to say `practice-level` or to run:

```
/corporate-legal:matter-workspace switch <slug>
```

With a matter active, the skill loads that matter's `matter.md` for matter-specific context and overrides, and it writes outputs here:

```
~/.claude/plugins/config/claude-for-legal/corporate-legal/matters/<matter-slug>/
```

The skill also tells Claude never to read another matter's files unless `Cross-matter context` is `on`.